**Letter to a new teammate about our code-review assistant on Claude Fable 5.1**

Welcome aboard. You will notice that our assistant sends Claude API requests while nobody is typing, and I want to explain why before you file it as a bug.

We cache the repository context with prompt caching, which lets later requests read a stored prefix at a discount. Reviewers often step away for 10 or 25 minutes, longer than the default 5-minute TTL, the entry's lifetime. The general answer for gaps of 5 to 60 minutes is the 1-hour TTL, which bills the cache write at 2× base input price. Claude Fable 5.1 changes the comparison, as do Claude Fable 5.2 and the Mythos counterparts. A read on them costs 0.025× base input price, so a hit is nearly free and a miss is far more expensive by comparison. Refreshing the short entry normally comes out cheaper than buying the long one. That stops being true if pauses regularly get close to an hour, so tell me if reviewer habits shift.

The idle requests are keep-alives. We leave the TTL at its default and, just ahead of expiry, send the last request again with `max_tokens: 0`. It yields no output tokens, resets the entry's timer and is billed only for the cache read.

Our normal turns stream, but the keep-alive has `stream` off, because `stream: true` is rejected alongside `max_tokens: 0`. We lose nothing by this. Streaming concerns how the response is transported and is no part of the cached prefix.

One limit matters for future features: a request that uses structured outputs (`output_config.format`) or runs inside Message Batches cannot be turned into a keep-alive. Give those the 1-hour TTL.